**The Connectors tab and the Capabilities tab in Claude Enterprise roles**

The Connectors tab of a Claude Enterprise custom role governs only the connectors that the organization has added. Its permissions don't apply to built-in tools such as web search or code execution. Those built-in features are governed on the role's Capabilities tab. An admin configuring a role therefore uses Connectors for added connectors and Capabilities for features that come with Claude.